Phase 7 of the `/feature-dev` command in the Feature Development Plugin (anthropics/claude-plugins-official) is Summary, the last of its seven phases, and its goal is to document what was accomplished. Claude is told to mark all todos complete and then summarize four things:

- What was built
- Key decisions made
- Files modified
- Suggested next steps